Three tool names appear together on one Claude marketplace plugin listing:

- `evaluate_webmcp`
- `get_credits`
- `reload_credits`

They belong to a plugin whose purpose is to review a single public HTTPS page and return an actionable build plan, based on that page's own content, for making it ready for AI agents. The plugin that supplies all three is WebMCP Evaluator.